A marketing director at an accounting software firm wants to study a rival's price plans, and she wonders what she should have ready before asking for help. The competitive-brief skill in Anthropic's product-management plugin (repository anthropics/knowledge-work-plugins) begins by scoping the analysis, and it tells Claude to ask the user three things.

The first is which specific competitor or competitors to analyze, or which feature area to compare across competitors. The second is the focus: a full product comparison, a specific feature area, pricing/packaging, go-to-market, or positioning. The third is context, meaning what decision the brief will inform: product strategy, sales enablement, investor/board materials, or feature prioritization.

For her case she would name the rival, choose pricing/packaging as the focus, and say the result is for sales enablement. Research comes after these answers, as the second step of the workflow.